After a certificate swap in a Kubernetes install of Claude Managed Agents sandboxes, pods already running still hold the previous CA, and they do so until replaced. That swap is due before day 825, the lifetime set by `-days 825` on the self-signed certificate. It consists of running the original `openssl` command and the two `kubectl` commands for `cma-dispatcher-tls` and `cma-dispatcher-ca` once more, followed by a dispatcher restart. The certificate being renewed is the one that the dispatcher serves to sandboxes.